Before onboarding day at a dental-supply distributor, a team lead wants a junior developer to start calling Claude from an order-lookup tool without losing a morning to a dead end. The lead's question is simple: will the junior even be able to get a credential?

That depends on the junior's role. In the Claude Console, a person can create a Developer API key, the secret that lets code call Claude, only if their role allows it, so the role is worth confirming first. The warning sign appears on the API keys page at `platform.claude.com/keys/api-keys`: a **Create key** button that is absent or disabled. Two explanations are possible. The person's role might not permit creating keys, or an organization admin might have turned key creation off.